Claude Opus 4.8 is more autonomous than prior models, so it benefits from a complete first human turn in coding products. That opening message should state the task, the intent behind it, and the relevant constraints, clearly and accurately. A well-specified description helps maximize the model's autonomy and intelligence and minimizes the extra tokens it uses after user turns. Ambiguous or underspecified prompts that are filled in gradually over several turns tend to lower token efficiency, and sometimes performance too.